**Q: Getting HTTP 400 with `-32020` on `events/poll`. My event name has non-ASCII characters. Related?**

It may well be. In the MCP Events extension proposal (SEP-3415, created 2026-10-05), a client on the Streamable HTTP transport puts the event name from `params.name` into the `Mcp-Name` header. When that name cannot be safely represented as a plain ASCII header value, it MUST be carried in the transport's Base64 sentinel format.

The server validates the header under the transport's server validation rules. If `Mcp-Name` is missing, or if it does not match `params.name`, the request is rejected with HTTP status `400 Bad Request` and the error `HeaderMismatch` (`-32020`). Check that you send the header at all, that it is encoded in the sentinel format where required, and that it names the same event as the body.